The environment key is the only Anthropic credential in the MongoDB cookbook's self-hosted sandbox for Claude Managed Agents; no org API key is used anywhere. On the host, the poller (`ant beta:worker poll`) uses the key to claim work. The same key is passed into each per-session container as `ANTHROPIC_ENVIRONMENT_KEY`, where it serves the per-session calls: the event stream, the lease heartbeat and the force-stop.